**Designers keep hitting our Inference hooks file size limit**

*If I exclude their role, can they upload bigger files? And is that all that changes?*

The limit stops applying, but more changes than that. Excluding a role in Claude Enterprise Inference hooks leaves its members out of inspection in their interactive sessions, provided they are set to **Custom roles**. With **Check files** on (file checks are in beta), those members get no file check, and your organization's size limit no longer covers them.

The role has to be a custom one that your organization created, since built-in roles aren't listed. Choose it under **Who is inspected**, with **Limit by role** on, in the selector labeled **Select roles to exclude**. To control who holds the role, use **Manage roles** on the roles admin page.